To expose a Model Context Protocol (MCP) server's tools as custom tools (tools your code runs) on a Claude Managed Agents agent (beta), your project needs an MCP SDK next to the Anthropic SDK, and the install differs by language. In Rust, two features are switched on: `cargo add rmcp --features client,transport-streamable-http-client-reqwest`. In Ruby, three gems are added together: `bundle add mcp faraday event_stream_parser`. PHP uses `composer require mcp/sdk`, C# uses `dotnet add package ModelContextProtocol`, and Java depends on `com.anthropic:anthropic-java-mcp`.